**Console settings vanish after a profile update**

A day after pushing a sign-in restriction to company laptops, an IT specialist at an architecture practice hears that Claude Desktop no longer follows the centrally managed settings. The app version is current.

The value of `forceLoginOrgUUID` in the managed profile is the thing to check. If it lists only other organizations' IDs, or Claude Desktop can't read it, the app uses only the managed profile and the Enterprise Admin Console's settings stop applying.

He compares the value with the one under **Organization settings > Desktop 3P > Connection**, in the **Allow only this organization with device management (MDM)** row under **Desktop sign-in**. A single ID has no braces or quotation marks. He corrects the value and restarts Claude Desktop. If the console's settings still don't return, he has the user sign in to the organization again.